How many keys can read our Claude directory data, and which are leftovers? A security engineer at an e-bike manufacturer has been answering that by asking around in chat.

The Compliance API offers a direct count. A call to the effective organization settings endpoint, `GET /v1/compliance/organizations/{org_uuid}/settings`, returns an `api_keys` array listing every Compliance Access Key configured for the parent organization. The array is the same whichever linked organization is queried, so one request is enough. There is an exception: a key for one organization lists only that organization's keys, so a full inventory needs a key that covers the parent.

The list includes more than working credentials. Deactivated keys stay in it with `is_active: false`. Keys whose only scope is the retired `read:compliance_org_settings` also remain for audit and cleanup, though that scope grants no access. The engineer sorts entries by `is_active` and `scopes`.